# Questions and Answers on Revising a Legal-Clinic Supervisor Guide

These answers concern `/legal-clinic:build-guide`, the skill in the legal-clinic plugin of Anthropic's claude-for-legal repository that helps a supervising attorney write a practice-area guide for the plugin's student-facing skills.

**What happens if my practice area already has a guide?**
The skill tells you that a guide exists and where it is, then gives you three choices: (a) revise it section by section, (b) start fresh and overwrite it, or (c) look at what is there first.

**What should a guide address?**
The skill's checklist covers what students need to know before touching a case (ethics rules, confidentiality, their scope of authority); the 3–5 most common student mistakes in the practice area and how the skill should catch them; when students must stop for your sign-off; the reading level for client communications; local rules, forms or deadlines every student should know; and when the skill should teach versus do. For that last item you can set a default and override it per document type.

**Do I have to answer every item?**
No. Claude is instructed to present the checklist at the start of the interview so that you can mark the items you already feel strongly about and those you want to think through. Anything you wave off is skipped, and the guide records it as "not specified — skill uses defaults."

**Why doesn't the guide carry the draft header?**
The header `[AI-ASSISTED DRAFT — requires student analysis and attorney review]` is for student outputs, and the skill tells Claude to leave it off. The guide is a supervisor configuration document kept beside CLAUDE.md in the plugin config directory, not in a matter workspace.